**Created successfully, but the web page is empty**

Elena's script reported that her customer support agent was created, and she has the ID. Yet when this founder of a travel agency logs in to look at it, nothing is listed.

The launch-your-agent Claude Code skill covers this under "I can't see it in the Console". The Console, the web interface at platform.claude.com, shows only the currently selected workspace. Claude Managed Agents objects live in the workspace that the API key belongs to. When those two differ, the objects exist but aren't displayed.

The skill's fix goes in this order:

1. Go to Settings → API Keys.
2. Find the key that created the objects.
3. Switch to that key's workspace.
4. Open Managed Agents.

The skill also has founders note which workspace a key belongs to at the moment they create it.